`repo:my-org/my-repo:*` is an unsafe `subject_prefix` for a Claude Workload Identity Federation rule with the `org:admin` scope. The trailing `*` turns off exact matching, and the pattern then covers GitHub Actions `pull_request` runs, including those triggered from forks. Anyone who can open a pull request against the repository can mint an `org:admin` token. Match one exact workload identity instead, pinned to a protected branch:

```text
repo:my-org/my-repo:ref:refs/heads/main
```